The owner of a climbing gym has a finished brand look and wants a membership page that matches it. Loose requests to Claude Sonnet 5 return a style that isn't hers.

A concrete alternative reliably moves Claude Sonnet 5 off its default design style, because the model follows explicit specs precisely. A useful spec can cover visual direction, layout, corner radius, typography, section order, button hover behavior and exact hex colors:

```text
Design a desktop membership page for a climbing gym.
Direction: cold monochrome, silver-gray deepening to near-black.
Layout: horizontal sections, centered max-width container, 4px corner radius everywhere.
Type: square, angular sans-serif with wide letter spacing.
Structure: hero, benefit grid, pricing, cta.
Buttons: flat, transition: all 160ms ease out.
Palette: #E9ECEC, #C9D2D4, #8C9A9E, #44545B, #11171B.
```

Generic wording such as "make it clean and minimal" tends only to land on another fixed palette.